A developer maintains a ticket-triage tool for a city transit agency, connected through an MCP tunnel in Claude Enterprise. She needs a new credential for the tunnel client and isn't sure whom to ask or where it gets made.

The credential is a connect token, and creating one is a job for an Owner, meaning someone with the Owner or Primary Owner role. She asks that person to do the following:

1. Go to **Organization settings > Tunnels** in claude.ai, at https://claude.ai/admin-settings/tunnels.
2. Open the tunnel's page.
3. Create a token under **Connect tokens**.

Every token needs a name of its own, so the old name can't be reused. Adding the date to the name solves that. The Owner should leave the old token active at this stage, since an install of the tunnel stack disconnects when its token is revoked.